Marta runs IT for an architecture firm whose staff use Claude Desktop on a third-party cloud. Some time ago she switched on a setting that keeps idle sessions from being cleared, and she wants to know whether she can still count on it next year.

She can't. On November 3, 2026, Anthropic's Claude changelog marked that setting, Suspend session deletion (configuration key `sessionRetentionHold`), as deprecated for Claude Desktop on third-party clouds. It stops working on December 17, 2026. The notice is aimed at IT and admins. To keep the idle sessions the setting has kept, Marta needs to set all three retention periods (`chatSessionRetentionDays`, `coworkSessionRetentionDays` and `codeSessionRetentionDays`) to 3,650 days first, and remove `sessionRetentionHold` only once devices have the new periods.